`/phone/devices` is the Zoom Phone API path for the collection of devices. A GET request to it lists devices (`listPhoneDevices`), and a POST request adds a device (`addPhoneDevice`). Appending a device ID gives `/phone/devices/{deviceId}`, where GET returns device details (`getADevice`), PATCH updates the device (`updateADevice`) and DELETE deletes it (`deleteADevice`). These operations appear under the Phone Devices tag in the Phone reference of the Zoom plugin in Anthropic's knowledge-work-plugins repository.

```
GET    /phone/devices
POST   /phone/devices
GET    /phone/devices/{deviceId}
PATCH  /phone/devices/{deviceId}
DELETE /phone/devices/{deviceId}
```